"Which of these will my service actually see?" asks a developer at a drone-mapping company, holding a list of scanning, review and reporting features that colleagues use with Claude.

Under Inference hooks, where a Claude Enterprise organization's AI security server allows or denies governed requests, the model calls that Anthropic runs for these features aren't sent, while related user activity is:

| Feature | Not sent to the server | Governed |
| --- | --- | --- |
| Claude Security scans (beta) | Hosted scans of connected repositories | A session a user opens to fix a finding; the Claude Security plugin in Claude Code |
| Code Review (research preview) | Reviews of GitHub pull requests | A local `/code-review` run in Claude Code |
| Smart reports | Model calls that build the reports | What a user types or uploads when creating one |

He writes test cases only for the right-hand column.